`AgentCreateParams::builder()` begins an agent definition for Claude Managed Agents (beta) in the Rust SDK. The builder receives the name and the model. After `.build()`, the system prompt and tools are chained onto the params value itself. In this example, `toolset` is an agent toolset built earlier with `BetaManagedAgentsAgentToolset20260401Params::new()`.

```rust
use anthropic::types::beta::agents::AgentCreateParams;

let params = AgentCreateParams::builder()
    .name("Coding Assistant")
    .model("claude-opus-5-6")
    .build()
    .system("You are a helpful coding assistant.")
    .add_tool(toolset);
let agent_id = client.beta().agents().create(params).await?.id;
```

Agents are persistent, so this call belongs in setup, with `agent_id` stored.